**Block-level `cache_control`: explicit cache breakpoints**

In Claude prompt caching, an explicit cache breakpoint is a `cache_control` field attached to an individual content block of the request. Prompt caching reuses a cached prompt prefix from a recent request to cut processing time and cost, and explicit breakpoints leave the choice of exactly what gets cached to the developer. The alternative on Claude Platform is automatic caching, which needs only one top-level `cache_control` field and puts the breakpoint on the last cacheable block.